An Enterprise Frontier Safeguards (EFS, in beta) approval that a company obtains by applying from a software vendor's link is not limited to requests sent through that vendor. The same approval covers requests that the company sends to Anthropic itself. Those direct requests have their own setup, done through the Finish setup step of the main EFS apply process.